**A cache miss the moment a job turns slow**

A video-editing app uses the Claude Messages API to plan edits and start renders. To keep early requests small, its developer adds the async tools wait tool only once a render is under way. Claude calls the wait tool when it is waiting on a tool call that is still running. Logs show that prompt caching works well until that exact request, when the cache is invalidated.

The timing of the declaration is the cause. The wait tool is an entry in `tools`, and adding it in the middle of a conversation changes `tools`, which invalidates the prompt cache. The fix is to declare the wait tool on the conversation's first request, even when no render has started yet. The `tools` list then doesn't have to change when the first slow call comes along.